A literature review tool shows graduate students a preview of every document that Claude read. Web articles preview correctly, but research papers appear as a long run of characters beginning `JVBERi0x`.

Those papers are PDFs. When the web fetch tool in the Claude Messages API retrieves a PDF, the document block in the result holds the content as base64-encoded data rather than plain text:

```json
{
  "type": "web_fetch_tool_result",
  "tool_use_id": "srvtoolu_02",
  "content": {
    "type": "web_fetch_result",
    "url": "https://example.com/paper.pdf",
    "content": {
      "type": "document",
      "source": {
        "type": "base64",
        "media_type": "application/pdf",
        "data": "JVBERi0xLjQKJcOkw7zDtsOfCjIgMCBvYmo..."
      },
      "citations": { "enabled": true }
    },
    "retrieved_at": "2025-08-25T10:30:02Z"
  }
}
```

The preview code should inspect the document's `source` before showing `data`. A `type` of `"text"` carries readable text. A `type` of `"base64"` with `media_type` `"application/pdf"` means that `data` must be decoded from base64 and treated as a PDF.